**Q: I'm new to the TypeScript Agent SDK. When Claude changes a few lines in a file, what does the tool call look like? Is it a diff or a regex?**

Neither. The `Edit` tool performs exact string replacements in files. Its input type, `FileEditInput`, has three required strings: `file_path` identifies the file, `old_string` holds the text to match, and `new_string` holds the text that replaces it. The fourth field, `replace_all`, is an optional boolean.

```typescript
type FileEditInput = {
  file_path: string;
  old_string: string;
  new_string: string;
  replace_all?: boolean;
};
```

Note the naming: the tool is called `Edit`, while its input type is `FileEditInput`.